Deletion by the developer, rather than a 30-day limit, is what ends the life of some of the output that Claude generates while running code. Data inside the code execution tool's sandbox container, including execution artifacts, uploaded files and outputs, is retained for up to 30 days. The files that persist until someone deletes them are the ones that code execution creates in a different place on the Claude API, namely the Files API.